**Design note: the protection layers of a Claude Enterprise MCP tunnel**

An MCP tunnel carries Claude's requests from Anthropic to MCP servers in an organization's network. Three layers guard those requests, and each answers a different threat.

*Outbound connection.* The tunnel client connects outward over TLS and authenticates with a connect token. A client that lacks a valid token cannot receive the tunnel's requests.

*TLS session.* Encryption runs through the tunnel from Anthropic to the organization's proxy, so networks and systems in between can neither read nor alter MCP payloads. Trust rests on the tunnel's certificate authority (CA) certificates. Anthropic checks the proxy's server certificate against those that are neither revoked nor expired, and it makes no connection to a tunnel that has no CA certificate. The organization keeps the private keys of both the CA and the server certificate.

*OAuth.* Sign-in on each MCP server blocks unauthorized use of tools by traffic that has already arrived at the server.

Separately, Anthropic restricts tunnel access, which keeps out callers on the internet.

The OAuth layer is needed even with the others in place. The TLS session gives no proof that a request originated at Anthropic. A system positioned between Anthropic and the proxy can inject requests of its own despite the access restriction, and it can drop traffic. Every MCP server therefore has to authenticate its callers.

The connect token has its own limit. A thief who holds only that token can pull requests over to their own tunnel client, where the requests can fail, but cannot read them.